# Gusto and QuickBooks Payroll in the month-end-prep payroll cross-check

The month-end-prep skill in Anthropic's Small Business plugin (GitHub repository anthropics/knowledge-work-plugins) includes Step 5a, which compares the payroll actually paid in a month with the payroll expense in the ledger. The step runs only if a payroll connector is connected. Gusto and QuickBooks Payroll are treated as peers, so whichever one is connected is used. With neither, Claude skips the step and says that the close packet (the spreadsheet and one-page PDF exported at the end) carries no payroll column.

The two connectors supply their figures differently.

| | Gusto | QuickBooks Payroll |
|---|---|---|
| Main call | `list_payrolls` with `include=totals` | `qbo_payroll_get_company_last_payroll_run` |
| Runs covered | Payrolls whose `check_date` falls in the target month | The most recent run; earlier runs in the month come from the payroll summary export |
| Caution | Contractor totals cover US contractors only | Confirm before the first close |

For Gusto, Claude reads `gross_pay`, `employer_taxes`, `employee_taxes` and `net_pay` from each payroll's `totals`. A second call, `list_contractor_payments`, covers the same date range with `group_by_date=true`, and from it Claude takes `total.wages` and `total.reimbursements`. The packet's footnote has to state the US-only limit on these contractor totals.

One rule applies to both connectors, and the skill words it as "Totals only, never people." The packet reports the month's totals and the count of runs. Employee names, rates and per-person amounts do not leave the connector, because they are payroll data and belong in a separate skill, `payroll-prep`.